Everyone at Luis's marketing agency has a Google Workspace account, and he does not want to copy a key file to every laptop. He has created a Desktop app OAuth client in the agency's Google Cloud project.

In-app Google sign-in suits this. Users of Claude Desktop on 3P sign in with their Google account to reach Google Cloud's Agent Platform (formerly Vertex AI). With the **Vertex AI** provider selected, Luis fills in the **Vertex AI credentials** card:

- Credential kind: **Interactive sign-in**
- GCP project ID: `your-gcp-project`
- GCP region: for example `us-east5`
- Google OAuth client ID: such as `1234567890-abc123.apps.googleusercontent.com`
- Google OAuth client secret: such as `GOCSPX-xxxxxxxxxxxxxxxxxxxx`
- Google OAuth scopes: left empty for the default
- Vertex AI base URL: optional

The GCP credentials file path field is hidden with this credential kind.